Exploring, visualizing and managing warehouse data without knowing SQL is what one Claude marketplace listing offers. Users state what they want in natural language, and the listing's own phrase for the prerequisite is "no SQL skills required". The integration making this claim is MotherDuck, and the data in question is whatever the user holds in a MotherDuck data warehouse.